Look at the file name of the release archive for self-hosted Claude Managed Agents and read what comes after the `v`. That is the release's version, and it is the image tag that the two Helm charts expect on Kubernetes. Ahead of the image builds, it goes into the variable `TAG` (for example, `1.2.3`). Two more answers are needed at that point. The registry from which the cluster can pull, such as `us-docker.pkg.dev/my-project/cma`, becomes `REGISTRY`, and the nodes' architecture, such as `linux/amd64`, becomes `PLATFORM`.